Escalation-flagger, a skill in Anthropic's claude-for-legal commercial-legal plugin, does not hold its own calibration for what warrants escalation. That calibration is kept in the team's practice profile, `~/.claude/plugins/config/claude-for-legal/commercial-legal/CLAUDE.md`. The skill directs Claude to check three things there when weighing a contract term: the playbook's stated position, its fallbacks, and its "automatic escalation regardless of dollar value" list.